**Review comments on a self-hosted worker deployment**

A teammate proposed this setup for a self-hosted Claude Managed Agents worker on the Claude API (beta, header `managed-agents-2026-04-01`). The worker claims work items and runs each session's tools in our sandbox.

```text
1. Run the worker as root, with the host's whole data disk mounted.
2. Call the memory store endpoints with ANTHROPIC_ENVIRONMENT_KEY.
3. Log each claimed work item in full, and save it to a shared volume.
4. Share /mnt/memory/ among all sessions, with no cleanup job.
```

**Line 1.** Tools inherit whatever permissions the process has, so every tool call here would run as root and see the entire disk. Apply least privilege to the process user, and mount only the directories the tools require.

**Line 2.** These calls will fail. `ANTHROPIC_ENVIRONMENT_KEY` is the environment service key, and the memory store endpoints reject it. Access to a memory store, which Anthropic hosts, requires the per-session `secret` that a work item can carry. The C# and Go SDKs name it `Secret`.

**Line 3.** A full dump of the work item would include that `secret`, which the worker uses in place of the service key. It must never be logged, and it must stay out of shared volumes and images. Pass it only into the sandbox that serves its session.

**Line 4.** The worker deletes its working copy of a memory store when it finishes with a session, but exiting without teardown leaves the copy under `/mnt/memory/`. Add a cleanup for leftovers, set the permissions on the path, and isolate sessions that share the filesystem. All three are ours to handle.